**Design note: planning for an exposed credential in Claude Managed Agents**

A deployment on Claude Managed Agents (beta) involves two kinds of secret, and each needs its own plan.

*Secrets the agent uses.* These live in vaults as credentials. Archiving or deleting a vault or credential removes the secret from sessions that are running, with no restart and possibly some delay. That action has limits. The sessions go on running, and any token the agent already fetched using the secret is still in the sandbox. Our response plan therefore follows the full stop sequence. We send `user.interrupt` on its own, pause the deployment if the agent is scheduled (or archive it to end the schedule permanently), and rotate the key at the service that issued it. If workflow runs are open, a `user.message` asks the agent to stop them. After the session reaches `idle`, we archive it to retain the history and delete it when that history has no further use.

*Secrets that call the Claude API.* These are API keys and Workload Identity Federation access tokens. Our servers have fixed public IP addresses that we control, and we use the first-party Claude API, the only platform where IP allowlisting (beta) works for Managed Agents. With the allowlist on, covered endpoints such as those for agents, sessions and vaults refuse requests from unlisted addresses, whichever of the two credential types is presented. A stolen key or token is much harder to use on those endpoints.

*Where the two must not mix.* The agent never receives a Claude API key or access token, not even through a vault, because the allowlist cannot be trusted to contain an agent that holds one. It covers our requests only. Cloud sessions, including those started by a scheduled deployment, have no address to list, so their network is limited separately.